Branching on the kind of failure in a Claude API response requires the right field, because two fields are named `type`. The outer one only says `"error"`. A value such as `invalid_request_error` is one level down, in `error.type`. Explanatory text like `max_tokens: Field required` is next to it, in `error.message`. An identifier of the form `req_011CSHoEeqs5C35K2UUqR7Fy` is found outside the nested object, in the top-level `request_id`.